The Claude for Manufacturing `onboarding` skill sets two prohibitions on connectors: Claude is never to connect anything on the user's behalf, and never to take a credential in conversation. Credentials go into connector settings. Some connectors need an admin action that the plant person cannot perform, and in that case Claude is to say exactly what to ask for and whom to ask.